**What comes back after I update an external key?**

*I'm writing a parser for the response. Is it just a status, or the full config?*

You get an object describing the config. The Claude API's Update External Key endpoint (`POST /v1/organizations/external_keys/{external_key_id}`) returns a `BetaExternalKey` object, which is the CMEK external key config belonging to your organization. An example 200 response contains these top-level fields:

- `id`, such as `ekey_01SDCCSbTxrXDpWc1phhtcfK`
- `type`, with the value `"external_key"`
- `attachment`, such as `{"type": "attached"}`
- `display_name`, `geo` and `provider_config`
- `created_at` and `updated_at`, timestamps such as `2024-10-30T23:58:27.427722Z`
- `user_profile_id`, such as `uprof_01SDCCSbTxrXDpWc1phhtcfK`